A dynamic workflow, as Boris Cherny described it on the Ramp episode of Office Hours, is Claude orchestrating a bunch of subagents. The agents can be executed in parallel or serially, and more rounds of adversarial verification may be added depending on what the task seems to need. Starting one is a matter of instruction: "you just tell Claude: use a workflow and Fable does it." Cherny, who created Claude Code at Anthropic, called it a new form of test time compute.